The full reranking pipeline in the Claude Cookbook guide "Enhancing RAG with contextual retrieval" (September 13, 2024) retrieves extra candidates and lets a reranking model select the most relevant ones. It suits RAG systems that need maximum accuracy and can tolerate latency, reaching 95% Pass@10, the rate at which the correct chunk is in the top 10. It adds 100-200 ms to each query and about $0.002 per query in API costs.